**What the three Messages API meters measure**

The Claude Messages API meters traffic in three ways for each model class: requests per minute (RPM), input tokens per minute (ITPM), and output tokens per minute (OTPM). Crossing any single meter returns a 429 error that identifies the exceeded limit, and a `retry-after` header, when included, gives the number of seconds to wait.

The two token meters work differently. OTPM applies in real time and counts just the tokens the model generates. A request that allows a large `max_tokens` and receives a 200-token answer adds 200 tokens to OTPM, so a generous value carries no rate limit penalty. The Java and PHP SDKs spell the parameter `maxTokens`; C# and Go spell it `MaxTokens`.

ITPM starts as an estimate made when the request begins, and the API adjusts it during the request to match the input tokens actually used. By default it counts only uncached input:

| Field | Meaning | Counts toward ITPM |
| --- | --- | --- |
| `input_tokens` | Tokens after the last cache breakpoint | Yes |
| `cache_creation_input_tokens` | Tokens being written to the cache | Yes |
| `cache_read_input_tokens` | Tokens read from the cache | No |

The first row is easy to misread, because `input_tokens` is only part of the prompt when prompt caching is in use. The full size is a sum:

```text
total_input_tokens = cache_read_input_tokens + cache_creation_input_tokens + input_tokens
```

A 50-token question about a 200k-token cached document reports `input_tokens: 50`, while the total input is 200,050 tokens.